# Design note: handling URL client IDs in an MCP authorization server

**Scope.** This note describes how an authorization server for the Model Context Protocol (MCP) processes Client ID Metadata Documents, the JSON files that clients host at the HTTPS URL they use as `client_id`. It follows SEP-991, created 2025-07-07. That proposal is Final and records the design as accepted; later protocol changes live in the current specification.

**Detection and fetch.** A URL-formatted `client_id` is the signal that a client is using this mechanism. The server SHOULD respond by fetching the document.

**Guarding the fetch.** The URL comes from an unknown party, which creates a Server Side Request Forgery (SSRF) risk: a malicious client could make the server send non-metadata requests on its behalf, for instance to a private administration endpoint the server can reach. The defense is to validate the URL, and the IP addresses it resolves to, before the request begins.

**Validation.** Two checks are MUST-level. The `client_id` inside the fetched document has to match, and redirect URIs have to match the ones the document lists.

**Caching.** Fetched metadata SHOULD be cached in line with HTTP headers. The recommended maximum is 24 hours.

**Localhost-only clients.** The server SHOULD show additional warnings when a client is localhost-only, because passing both validations does not rule out an attacker impersonating a legitimate client on a local port. Fully mitigating that attack falls outside SEP-991's scope. In a localhost redirect scenario the exposure is the same as with Dynamic Client Registration (DCR), the method in which clients register just in time at a register endpoint.

| Behavior | Level |
| - | - |
| Fetch the document | SHOULD |
| Match `client_id` | MUST |
| Match redirect URIs | MUST |
| Cache metadata | SHOULD |
| Warn on localhost-only clients | SHOULD |